**How is access controlled for the Lightbringer plugin? Is it one blanket permission?**

It is not a single permission. Access through the Lightbringer plugin for Claude is scoped to your authenticated Lightbringer organisation, and the connection is made via OAuth, an authorisation protocol. Consent comes in two separate parts: one for read access and one for write access. Two limits therefore apply together. The first is scope, since Claude's access through the plugin covers the Lightbringer organisation that you authenticated with. The second is the type of access, since agreeing to let Claude read is a different consent from agreeing to let it write.